**Reference questions: CloudTrail event types for Claude Platform on AWS**

*What are the two classes?* CloudTrail labels every IAM action of Claude Platform on AWS, in the `aws-external-anthropic` namespace, as a Data event or a Management event. Data events are high-volume, data-plane operations. Management events are control-plane operations.

*Which actions are Management events?* Two groups are. Vault and webhook actions qualify because they hold secrets, namely vault credentials and webhook signing secrets, and they benefit from audit logging that is on by default. Workspace, external key, telemetry destination, compliance and rate limit increase request actions qualify as organization-scoped control-plane operations.

*What is left for Data events?* All other actions fall here: inference, batch, model, file, skill, user profile, usage and cost, plus the Claude Managed Agents actions apart from vault and webhook.

*Can an action without an API route be classified?* Yes. `ListAccountRateLimitIncreaseRequests` and `CreateAccountRateLimitIncreaseRequest` lack a public route, yet they belong to the Management class. They govern **Request higher limits** on the **Rate limits** page of the Claude Console: the first lets a principal see the button, the second lets it send a request, and the Claude Console Admin role is needed as well. Merely viewing limits there bypasses IAM action checks. The two actions are account-scoped, so they require `Resource: "*"` and are not granted by a workspace ARN.

*Do beta requests use separate actions?* No. The action that authorizes a route also authorizes that route with the `anthropic-beta` header. `CreateInference`, for example, covers `POST /v1/messages` with or without it.